**A stalled rollout of a Claude Enterprise MCP tunnel on Kubernetes**

A stalled rollout is one in which the new pods of a Claude Enterprise MCP tunnel don't become Ready, where Ready means connected to Anthropic. The old pods that remain are still serving, but only until they restart, so correct whatever stalled the rollout right away. By contrast, a finished change leaves no old pod and shows each new pod as Ready. For an install named `mcp-tunnel`, `kubectl -n mcp-tunnel get pods -l app.kubernetes.io/component=gateway` lists the pods to inspect.